**Decision guide: what to ask of the Miro connector for Claude**

The claude.com marketplace describes its Miro connector in one line: "Access and create new content on Miro boards". Connecting Claude to Miro allows either summarizing an existing board or building a new one from scratch. The right request depends on what a user already has in hand.

**The material is already on a board.** Ask for a summary. This is the access side of the connector.

**A session is coming up and the canvas is empty.** Ask Claude to generate the content. Workshops, sprint planning and product strategy sessions are the occasions for which the listing pitches the connector, and the content it mentions includes layouts, frames, sticky notes, images, docs, diagrams, tables and more.

**There is a topic but no findings yet.** Ask for research. Claude can investigate a subject such as competitors, user feedback, market trends or prior art, then arrange what it finds on a fresh board. The findings take the form of diagrams, sticky notes, tables, docs and images, and the listing describes the result as ready to share with a team.

**A complex idea exists in writing and needs a picture.** Ask for a diagram. The input can be a prompt, a PR (pull request) or a spec. The output is drawn directly on the Miro canvas as an architecture, sequence-flow, ERD (entity-relationship diagram) or user-journey diagram.

The last two cases differ mainly in where the content originates. With research, Claude gathers the findings; with visualization, the user supplies the prompt, PR or spec.